Why do features still take so long to ship when the code now arrives so quickly? A chief technology officer asks this after her developers adopt Claude Code, an agentic coding tool. Anthropic's AI-native SDLC playbook answers that code is no longer the bottleneck. It argues that the traditional software development lifecycle (SDLC) was designed for an era when writing and implementing code was the most time-consuming and expensive stage, and that its controls assume every step is performed by humans. PRDs, estimation rituals and product security reviews existed to force alignment during what could be weeks, months or quarters of development work. According to the playbook, many teams keep the same approval gates, reviews, handoffs and policies, which stalls the gains from agentic coding. It says the lifecycle needs the same level of transformation that implementation has undergone.